After five hours in one Claude Code session, a data analyst moves from cleaning a dataset to building a report script. She has plenty of room left in the session, yet she wonders whether the morning's leftover material could affect the quality of the afternoon's work.

The name for her concern is context rot. Anthropic's April 15, 2026 guide to session management in Claude Code describes it as the observation that model performance degrades as context grows. Context here means everything the model sees at once, including the conversation, tool outputs and files read.

The guide gives the cause as well: attention gets spread across more tokens, and older, irrelevant content starts to distract from the current task. Her morning's cleaning work is that kind of older content. The guide calls the impact of using context on performance slight.